An auction house uses Claude to list lots in cataloging software. In one turn Claude requests three steps: open the price field, type a reserve, press Enter. The first step fails, yet the developer's loop carries on with the other two.

With `computer_toolset_20260801`, the computer use toolset on the Claude API, several `tool_use` blocks in one turn form a batch action, and the application is expected to handle it in a set way. It runs the blocks sequentially and stops at the first one that fails. Each block left over is skipped and answered with this exact wording:

```
Not executed: an earlier computer action in this turn failed.
```

Here the typing and the key press would each receive that text. If the loop isn't ready for batches, the tool's parameters provide a way to limit Claude to a single action per turn in the meantime.